**`claudeCode.promptSuggestions` in the Claude Code VS Code extension**

`claudeCode.promptSuggestions` is a setting of the Claude Code VS Code extension that turns prompt suggestions off. It was added in Claude Code 2.1.326, released on November 16, 2026, and was listed as a VS Code addition. The exact setting name is:

```
claudeCode.promptSuggestions
```